Leila, a senior engineer, launched a travel itinerary assistant built on Claude and soon received complaints. Her pre-launch checks were requests like "three days in Rome." Actual travelers pasted in half-finished plans, asked several things at once and wrote in fragments. She is embarrassed that she missed it.

This is a trap that engineers at every level fall into. It is natural to write a prompt for a serious application and test it once or only a few times, using inputs that seem obvious to the author. Real users then interact with the prompt in ways the author never anticipated. The way out is systematic prompt evaluation: Leila runs the prompt through an evaluation pipeline, meaning automated testing that gives objective scores across a wide range of scenarios, and revises it based on those scores. That process can reveal issues before a prompt reaches production.